**A wrapping folder uses up path allowance**

Putting a plugin's contents inside one top-level folder of the archive is allowed, but the folder spends one of the 12 permitted path levels and part of the 472 characters a path may hold. The file name occupies a level as well, and the name alone cannot exceed 255 characters. The Plugins API for Claude Enterprise organizations applies these upload limits when creating a plugin and when creating a version.